The IHME GBD connector for Claude, which covers the Institute for Health Metrics and Evaluation's Global Burden of Disease (GBD) study, lists six tools whose names begin with "build" on its marketplace page:

```
build_choropleth_map
build_disease_children_profile
build_disease_profile
build_location_children_profile
build_location_profile
build_risk_outcome_profile
```

Two further tools on the same page do not use that prefix: `check_profile_cache` and `define_term`.